Which stored credential is each running pod really using? A developer at an orchard cooperative has edited the values file for a harvest-logging assistant and wants the answer from the cluster itself.

In a Helm install of a Claude Enterprise MCP tunnel, gateway pods receive the connect token through the `TUNNEL_TOKEN` environment variable, which references a Secret. This command prints the Secret that each pod reads:

```bash
kubectl -n mcp-tunnel get pods -l app.kubernetes.io/instance=mcp-tunnel,app.kubernetes.io/component=gateway \
  -o jsonpath='{..env[?(@.name=="TUNNEL_TOKEN")].valueFrom.secretKeyRef.name}'
```

Run it after pointing `tunnel.connectTokenSecret` at a new Secret, applying the change, and seeing each new pod become Ready. Continue only if the output holds the new name and no other. If the old name still appears, don't move on to revocation, since revoking a token disconnects an install that uses it. Use your own install name if it isn't `mcp-tunnel`.